Trying to restock a plan in the ACME Mobile demo of anthropics/commerce-agents raises `ChangeNotApplicable`. In this telecom example a plan's `stock` field holds its count of active lines, and that count is reported in `guardrail_notes` by both `stage_price_update` and `stage_promotion`. Once a change is applied, it is written back to the storefront. The `MerchantBackend` with this behavior is built over the storefront's own `MockTelecom` backend and is named `MockTelecomMerchant`, in `api/mock_merchant.py`.